**Q: Just to confirm before I build on it: files the agent writes in the claude-quickstarts Cloudflare Worker demo aren't persisted, are they?**

They are not. In the Cloudflare Worker variant of the self-hosted sandbox demos in anthropics/claude-quickstarts, the filesystem is a `Map<string, string>` that lives in the memory of the Durable Object running the session. When Cloudflare evicts that object, the filesystem is gone, including anything the agent created with `write` or changed with `edit`. For that reason the demo's README says to treat this variant "as a reference for the runner API, not as somewhere to keep work."